Messages with the `assistant` role, when sent through the Claude API's OpenAI SDK compatibility layer, have full support for string `content`, array parts of type `text`, `tool_calls` and `function_call`. Three items are ignored: content parts of type `refusal`, the message's `audio` field, and the message's `refusal` field.